**Admin here. How do I set the starting permission mode for all our developers' Claude Code terminals, and can their personal settings file override it?**

Put `permissions.defaultMode` in managed settings, which covers every terminal session in your organization. A developer's `~/.claude/settings.json` won't win: for terminal sessions, a managed default takes precedence over the user-level one, and a project default in `.claude/settings.json` outranks the user-level one too.

If the value is server-managed, a session may start in a different permission mode until that value has been cached. The setting also governs only the starting mode. Developers can still switch a terminal session to auto mode unless you set `permissions.disableAutoMode` to `"disable"` in managed settings.